**Q: We've restricted network egress, so Cowork can't reach anything online outside those rules, correct?**

Not entirely. Claude Cowork does respect your current network egress permissions, the rules for outbound network access, but those permissions have exceptions. They don't apply to the web fetch tool, the web search tool, or MCPs, and that last group includes Claude in Chrome.

Web fetch has its own boundary: it runs server-side and is limited to search results and URLs that you have shared.

Cowork carries unique risks because it is agentic and has internet access, so account for these exceptions. On Team or Enterprise plans, owners can turn off web search in Organization settings > Capabilities and Claude in Chrome in Organization settings > Claude in Chrome.